**Q: My dashboard records how long each Claude API call takes. A teammate says that number isn't "TTLT". What's the difference?**

Your teammate is right whenever a task involves more than one call. Time to last token (TTLT) is how long it takes until the full task is finished, and it includes every model call and every tool run along the way. Suppose an agent built on the Claude API calls the model, runs a search tool, then calls the model again to write the answer. TTLT covers both calls plus the time the search took. A per-call timer reports only the pieces. To get TTLT, start the clock when the task begins and stop it once the whole task is done.